Claude Code's Bash sandbox, when switched on, stops a command that Claude Code runs itself from saving a renewed `ant` token. This affects `ant models list`, the command that renews the `ant auth login` sign-in read by the `anthropic` Ruby gem (which, through at least version 2.22.0, does not renew it). After a sandboxed run, the user may have to sign in again. The user should type the command at the Claude Code prompt instead, and use the second line only if the first fails:

```
! ant models list
! ant auth login
```